**I went looking for a top-level path for disposition sets in Zoom Contact Center and came up empty. Where are they hiding?**

Disposition sets are nested under dispositions, at `/contact_center/dispositions/sets`. The Zoom Contact Center API gives them five operations in the Dispositions tag:

```
GET    /contact_center/dispositions/sets                      listSets
POST   /contact_center/dispositions/sets                      createSet
GET    /contact_center/dispositions/sets/{dispositionSetId}   getSet
PATCH  /contact_center/dispositions/sets/{dispositionSetId}   updateSet
DELETE /contact_center/dispositions/sets/{dispositionSetId}   deleteSet
```

The first two list and create sets, and the last three retrieve, update and delete one set by its `{dispositionSetId}`. The operation IDs say only "Set" or "Sets", so a search for "disposition" among the IDs in the partner-built Zoom plugin's Contact Center reference will miss them.